To give a whole team the same Claude tooling, an owner of a Team or Enterprise organization can distribute plugins through marketplaces or approve member-published plugins for the organization library. Members find the available ones on the Discover tab of Customize > Plugins and add them themselves, but they cannot edit them. Plugins delivered this way are called organization-managed plugins, a separate category from the colleague-shared ones listed under Shared with you.